Logging custom tool failures takes one line when the TypeScript SDK executes the tools for a Claude Managed Agents (beta) session. The object that runs them yields its tool calls asynchronously, so the client iterates over it, checks each call's error flag and writes the tool's name to the console:

```typescript
const runner = client.beta.sessions.events.toolRunner(session.id, { tools: [runTests], maxIdleMs: 0 });
for await (const call of runner) if (call.isError) console.error(`${call.name} failed`);
```

Here `runTests` is a tool defined with `betaZodTool`, and the async iterable is the session tool runner.